**Archive Workspace**

Archive Workspace is an operation in the Claude platform's beta organization API that archives one Workspace. Its method is `POST`, and its path is the single-Workspace path with `/archive` added at the end. The `{workspace_id}` placeholder in the path identifies which Workspace the request archives.

```
POST /v1/organizations/workspaces/{workspace_id}/archive
```